**Q: Why does a workshop about slide-deck agents need Docker?**

In Anthropic's Eval-Driven Agent Development workshop (anthropics/cwc-workshops), the grader relies on a render image, which is LibreOffice running in a container. The workshop evaluates a Claude Managed Agent that generates slide decks, and the image is built locally with this command:

```bash
docker build -t cwc-pptx-render .
```

The workshop's CLAUDE.md, which holds instructions for Claude when it works in the repository, tells Claude to kick off that build as soon as possible during setup and to run it in a subagent. The stated aim is to make sure the Docker image is pre-built. The README lists the same build as step 3 of setup, after installing packages and authenticating.